**Three threads in my Managed Agents session ran side by side for ten minutes. Does the session's running time show thirty minutes? And where do I find it next to the spend?**

It shows the overlap once. In Claude Managed Agents (beta), session-level `active_seconds` counts overlapping activity from concurrent threads a single time, so the shared ten minutes are not tripled.

Both numbers are on the session object, which carries its `budget` and a `usage` object. `usage.list_cost` is the session's consumed list cost, meaning its consumption priced at public list rates. `usage.active_seconds` is the running time that the runtime cost is priced on. Java and PHP name the fields `usage.listCost` and `usage.activeSeconds`; C# and Go use `Usage.ListCost` and `Usage.ActiveSeconds`.